Priya teaches private piano lessons, and her question is practical: can an AI assistant actually change her business records, such as adding a new student or correcting an entry, or can it only look at them?

For the Zoho Solo MCP connector, the answer is that it can make changes, under one condition. The connector, which appears in the Claude marketplace as Zoho Solo and lets AI assistants run day-to-day business operations in natural language, is described this way in its listing: "With the required permissions, it can create, update, and manage business records and activities."

Adding a record falls under creating, and correcting one falls under updating. Both depend on the connector having the required permissions, so Priya should count on these actions only when those permissions are in place.